**Removing "Based on..." lead-ins from Claude's output**

Text headed for a UI field often shouldn't begin with "Here is..." or "Based on...". Such lead-ins are called preambles. With Claude 4.6 and later models or Claude Mythos Preview, a partial last assistant message (prefill) can't suppress them because it triggers a 400 error. You can direct the answer into XML tags, structured outputs or a tool call, and trim any stray lead-in in your own post-processing code. You can also state the rule in the system prompt:

```text
Respond directly without preamble. Do not start with phrases like 'Here is...', 'Based on...', etc.
```